**Q: Strange one. After upgrading the Anthropic Python SDK from 0.x to v1, our `respx` mocks stopped catching Claude calls and Sentry shows no HTTP activity for them. What happened?**

Both tools hook the `httpx` library, and v1 sends its requests through `httpx2`, an API-compatible fork. The tools keep working but silently stop seeing the SDK's traffic. To fix it, run `httpx2.alias_httpx()` before anything imports `httpx`:

```python
import httpx2

httpx2.alias_httpx()  # must run before anything imports httpx
```

Order matters, so place the call ahead of your other imports. The same step applies to the mocking libraries `respx`, `pytest-httpx` and `vcrpy`, and to the `httpx` instrumentation of OpenTelemetry and Sentry.